**When the API drops Claude Opus 5.6 thinking blocks**

Thinking blocks produced by Claude Opus 5.6 are dropped by the API in two situations. One is a request to a different model. The other is a request from an account that neither produced the blocks nor is linked to the one that did; on the Claude API, accounts are organizations. Continue each conversation where it began, and keep sending the full history so that Claude Opus 5.6 can read its blocks again after a switch back from another model.